**Q: I figured the efficient approach is one giant Claude skill covering brand rules, client reports and everything else my team does. Fewer things to manage, right?**

The better design is the opposite: create a separate skill for each workflow. Multiple focused skills compose better than one large skill, and Claude can automatically use several skills together. A custom Claude skill works best when it solves a specific, repeatable task and defines when it should be used, rather than trying to do everything.

In your case, that means one skill for brand guidelines and another for the client report workflow. Each gets its own skill.md file and its own description, the field Claude uses to decide when to invoke that skill.